# The egress policy during a forward proxy migration in Claude Enterprise MCP tunnels

In a Claude Enterprise MCP tunnel, the tunnel client connects outbound to Anthropic, either directly or through the network's HTTP forward proxy. On Helm, the chart's egress policy, configured in `values.yaml`, lists where the pods may send traffic. Two of its keys matter here: `networkPolicy.egress.anthropic` and `networkPolicy.egress.mcpServers`.

Consider a stack that is already running and whose operator listed the forward proxy under `mcpServers`. That listing is a stopgap, and it leaves the pods' direct route to Anthropic open. The migration therefore has two halves. The first adds the temporary entry, and the second takes the direct route away. The second half belongs to exactly this situation, a running stack with the proxy under `mcpServers` in the chart's egress policy.

The second half rewrites both keys. The Anthropic rule, `networkPolicy.egress.anthropic`, receives the forward proxy's IP ranges and port. The `mcpServers` list loses the forward proxy and keeps every other entry.

Timing depends on evidence about each pod's path. A tunnel client that lacks the proxy's address goes straight to Anthropic and still logs `relay authenticated`, so that log line can't distinguish a proxied pod from a direct one. A direct pod loses its connection once the route closes. The evidence comes from the client's `doctor` command, run on every pod:

```bash
kubectl -n mcp-tunnel exec <pod> -c tunnel-client -- \
  /tunnel-client doctor --config /etc/tunnel-client/config/tunnel-client-config.yaml
```

A pod passes when both `relay.anthropic.com` hostnames show a `path` line naming the forward proxy and an `auth` line beginning with `OK`. The `path` lines begin with `SKIP`, because the `auth` check is the one that tests the connection. Only when all pods pass does the second half begin. An install with another install name uses that name in place of `mcp-tunnel`.